**How many project tag values come back per request?**

*Our tag key has a few hundred values but I only receive 20 from the Claude Admin API. Can I set the size to 500 and fetch everything at once?*

Not in one call. List Project Tag Values has an optional `limit` query parameter for the number of items per page. Its default is `20`, which is what you're seeing, and it accepts values from `1` to `100`, so 500 is out of range. Ask for the maximum like this:

```
GET /v1/organizations/apps/project_tag_keys/{project_tag_key_id}/values?limit=100
```

For the remainder, pass each response's `next_page` cursor as `page` until `next_page` is `null`. The endpoint belongs to the project tags Admin API, in beta for eligible Claude Enterprise organizations.